**We're a standalone org with no parent. Why is `account_deleted` never in our Compliance API Activity Feed?**

Because it is an account-level activity, one that belongs to a member's account and has `organization_id` set to `null`. An organization without a parent organization does not receive this class of activity at all, which also covers things like trusted device and step-up verification events.

Even where a parent exists, access is narrow: these activities are returned solely to a key for the parent organization. A key scoped to a single linked organization doesn't get them. What it gets in their place is that organization's copies of sign-ins and sign-outs, such as `magic_link_login_succeeded` and `user_logged_out`.